**Inference hooks: separate URL for tool calls? How do I correlate them with prompts?**

You don't need another URL. With Inference hooks (Claude Enterprise only), Anthropic sends your AI security server a prompt frame carrying the conversation transcript and a tool call frame listing the tool calls Claude produced. Both arrive at the one configured endpoint, and the tool call frame uses the same headers, the same signature, and the same top-level fields, so your existing verification and parsing apply.

For correlation, use `session_id`: where it is set, the two frames carry an identical value. `request_id` won't link them, because the tool call frame gets its own. That identifier is opaque on both kinds of frame, so don't try to read meaning out of it.